A finance student preparing a stock pitch has titled his charts "Revenue" and "Valuation". His tutor says that a reader flipping through cannot tell what each one shows, and asks him to find a pattern that professionals use.

The Equity Research Initiation Report Template, part of the initiating-coverage skill in Anthropic's anthropics/financial-services repository, sets this title format:

```
Figure X - [Company] [Specific Metric] [Type of Chart/Analysis]
```

The title carries the figure number, then the company, the specific metric and the type of chart or analysis. The template's own examples include "Figure 1 - [Company] Stock Price Performance", "Figure 6 - DCF Sensitivity Analysis ($/share)" and "Figure 7 - Valuation Football Field". The last two examples omit the company name, and Figure 6 states its unit in parentheses. The student's "Revenue" chart could follow another example, "Figure 3 - [Company] Revenue by Geographic Region".